**Briefing: the tools and permissions of the Zoho Billing MCP connector**

*Purpose.* The Claude marketplace lists a connector called Zoho Billing. A connector of this kind links an AI assistant to an outside service, and MCP in its name is short for Model Context Protocol. The listing's summary reads: "Zoho Billing MCP Server lets AI assistants access and manage billing and subscription data using natural language."

*Tools.* A tool is a named operation that the connector makes available to the assistant. The Zoho Billing connector provides four of them:

- `ZohoMCP_executeTool`
- `ZohoMCP_getFeatures`
- `ZohoMCP_getSchema`
- `ZohoMCP_listTools`

All four names begin with the prefix `ZohoMCP_`. The marketplace listing gives the names alone, with no parameters and no description of what each tool returns.

*Condition on changes.* The connector's ability to alter data is stated conditionally. In the listing's words, "With the required permissions, it can create, update, and manage billing operations and records." Anyone reporting this capability should keep the opening clause, since creating, updating and managing are all described as depending on the required permissions.

*What the listing leaves open.* It does not say which permissions are required, and it does not match any of the four tools to a particular action such as creating or updating a billing record.